The `auth` route in the example below lets the proxy of an MCP tunnel on Claude Platform (research preview) forward backend OAuth calls to your authorization server. It sits under `routes` next to the route for the MCP server:

```yaml
routes:
  mcp: http://your-mcp-server:8080
  auth: http://your-auth-server:8080
```

After editing `routes`, restart the proxy with `docker compose restart mcp-proxy` or with `helm upgrade`.